Preferred is a tier in the Claude Service partners directory, the claude.com listing of certified experts who help organizations roll out Claude. It sits alongside the Global Premier and Select tiers. Under the heading "Preferred partners", the page shows firms including Aivar Innovations Private Limited, Bounteous, Caylent, CI&T, Classmethod and Entelect.